**Q: New to this. How do I make the Claude API actually enforce the thinking-history check on my test conversations so I can count the breaks?**

The check belongs to preserved thinking: on models such as Claude Fable 5.2, a replayed `thinking` block must match the system prompt, tools and messages that preceded it. Every request in your test slice needs two things. Send the beta header `anthropic-beta: thinking-binding-controls-2026-08-01`, and explicitly set `prefix_mismatch_behavior` to `drop_block`:

```json
"thinking": {"type": "adaptive", "block_binding": {"prefix_mismatch_behavior": "drop_block"}}
```

Together they turn enforcement on for each request and add the report to the response. Put both on all requests in the slice, since the setting applies per request.